**Q: Am I right that GrowthBook Skills can audit the flags we already have and point out which ones are due for removal?**

That's correct. The discovery skills in the GrowthBook Skills plugin let you search, filter and audit your flag inventory, according to the plugin's Claude marketplace listing. They also surface cleanup candidates, which are chosen based on staleness criteria. The command for finding and auditing existing flags is `/growthbook:flag-search`. Removal has its own command: once you have candidates, `/growthbook:flag-cleanup` is the one the listing gives for safely removing stale flags.